**Design note: when response type mismatches should surface in a C# service**

*Context.* Our service calls the Claude API through the Anthropic C# SDK and passes the returned message through several layers of code. On rare occasions the API might return a response that does not match the type the SDK expects. The SDK's default is lenient: nothing is thrown when the response arrives. `AnthropicInvalidDataException` appears only at the moment code directly accesses the mismatched property, which for us could be far from the call site.

*Options.* The SDK offers three ways to check upfront that a response is completely well-typed. In the snippets, `parameters` is a `MessageCreateParams`.

The first is an explicit call on the result:

```csharp
var message = await client.Messages.Create(parameters);
message.Validate();
```

The second turns on checking for the whole client:

```csharp
AnthropicClient client = new() { ResponseValidation = true };
```

The third applies it to one method call:

```csharp
var message = await client
    .WithOptions(options => options with { ResponseValidation = true })
    .Messages.Create(parameters);
```

*Decision.* We set `ResponseValidation = true` on the shared client, so that no developer has to remember a `Validate()` call.

*Related handling.* A type mismatch is distinct from the two common failures. `AnthropicApiException` means the API answered with an error response, while `AnthropicIOException` means the SDK was unable to connect. Our boundary layer catches `AnthropicException`, the base class that every SDK exception extends, and logs the concrete type so the three cases can be told apart.